`/claude-api hillclimb` is a Claude API skill from Anthropic that can iteratively improve an app against an existing eval, a set of test tasks that scores how the app performs. Because it works against an eval that is already in place, that eval comes first. According to Anthropic's October 22, 2026 article on folding subagents, an agent's system prompt is one of the things the skill can be used on.